# Decision guide: configuring a new reference source for Anthropic's fraud-detection skill

These questions apply when adding a source to `fetch-reference.js`, the loader that fills `reference.duckdb` for the fraud-detection skill in the anthropics/healthcare repository.

**Is it a data.cms.gov DCAT entry with a clean CSV?** That is the `cms-catalog` kind. The script resolves the URL from data.json, downloads it with curl and loads the table through `ingestCsv()`, which has an iconv fallback. The temporary CSV is then deleted.

**Does the file have a clean header after fetch or unzip?** The skill's `scripts/CLAUDE.md` says that such a source needs only:

```
ingest:{table, glob}
```

A `csv`, `zip` or `mcd-coverage` source with `ingest:` passes through `ingestLocalCsv()`, which runs `CREATE TABLE AS SELECT * FROM read_csv(glob, …opts)` and keeps the raw files. The `leie`, `article_x_*`, `lcd*` and `ncd_*` tables are the simple case, with a header in row 1 and plain `read_csv(header=true)`.

**Is the file messy?** `scripts/CLAUDE.md` advises preferring a `preprocess` step that emits a clean CSV over stacking more `read_csv` options. It gives two reasons: the resulting CSV is greppable, and the ingest stays uniform. Some existing tables do rely on options. The `pfs` file has a 10-row title and copyright preamble and 32 positional columns, and it is loaded with `skip:10, all_varchar:true` plus a `select` for the roughly 10 columns that detectors use.

**Has a `read_csv` option or column spec changed for files already downloaded?** Run `fetch-reference.js` with `--ingest-only`. The flag skips fetch and unzip, and repeats preprocess and ingest over the cached files.